An engineering manager named Tomasz has four new hires who will work with Claude on Amazon Bedrock. He has been writing his own check-up questions after each week of study, and he would like the hires to test themselves and have something to show at the end.

The Claude Academy course "Claude with Amazon Bedrock" already includes this. It has 8 quizzes. Seven of them close a module: working with the API, prompt evaluations, prompt engineering, tool use, Retrieval Augmented Generation, features of Claude and Model Context Protocol. The remaining one is the final assessment quiz. The course also offers a completion badge. For scheduling, the Retrieval Augmented Generation quiz is quiz 5 of 8 and is listed at 4 minutes. Tomasz can send his hires to the course at academy.claude.com and drop his home-made questions.